Status line placement was the only difference between two arms of Anthropic's August 18, 2026 test, a 20-issue triage job on Claude Sonnet 5 with the 5-minute prompt cache. The line was 25 tokens long. At the front of the system prompt, three runs cost between $4.12 USD and $4.47 USD, averaging $4.24 USD. At the end of the newest user turn, after the last cache breakpoint, three runs cost between $0.55 USD and $0.61 USD, averaging $0.59 USD.